**Claude Mythos Preview and `temperature`, `top_p`, `top_k`**

Claude Mythos Preview falls under the same parameter rule as Claude 4.7 and later models. If a Claude API request to it sets `temperature`, `top_p` or `top_k` to a non-default value, the response is a 400 error, even when the API version predates `2026-10-21`. Version `2026-10-21` goes further and removes the three parameters altogether. Requests to Claude Mythos Preview should leave them out and rely on prompting to shape behavior.